Ben's storefront lives in one folder and its shared component library in another. He has been copying library files into the storefront so that his agent can see them.

The TypeScript Agent SDK makes the copying unnecessary. In the options for `query()`, `cwd` sets the current working directory and defaults to `process.cwd()`. `additionalDirectories` (`string[]`, default `[]`) lists further directories that Claude can access.

```typescript
import { query } from "@anthropic-ai/claude-agent-sdk";

for await (const message of query({
  prompt: "Update the checkout page to use the shared button",
  options: {
    cwd: "/work/storefront",
    additionalDirectories: ["/work/components"],
  },
})) {
  console.log(message);
}
```

Adding a directory can bring in more than file access. The SDK passes each entry to Claude Code as `--add-dir`, so with the `project` setting source, Claude Code also loads that directory's skills, commands and subagents.